**User consent tab on M365 MCP Server for Claude**

The **User consent** tab, on the **Permissions** page of the **M365 MCP Server for Claude** app, lists permissions granted to individual users. That app is the Anthropic connector app for the remote Microsoft 365 connector in Claude Desktop on 3P. The Microsoft Entra admin center displays these grants but cannot revoke them. An administrator who finds a write scope such as `Mail.ReadWrite` on this tab removes it with Microsoft Graph or PowerShell.